Six steps lead from a user's currency choice to swap curve trade ideas in the partner-built LSEG plugin for Claude. Input is gathered first, and the available swap templates are discovered second. The third step builds the swap curve, the fourth overlays the government curve on it, and the fifth decomposes real rates. Curve strategy views are synthesized in the sixth and final step. This sequence is the workflow of the `/analyze-swap-curve` command in anthropics/financial-services.